**What should we log when a bucket setup call is refused?**

Q: We run EFS storage automation in Python and Java, plus some `ant` commands. What should on-call engineers look at when the Admin API says no?

A: Point them to `error.details.error_code` in the response body. For Enterprise Frontier Safeguards (EFS, in beta) customer-owned storage requests, the `ant` CLI prints the whole body when the API refuses a request, so keep its output. With the Anthropic SDKs for Python, TypeScript, C#, Go, Java, PHP, and Ruby, the call fails with an error whose text holds the whole body, so logging that text captures the code.

Rust is the exception if you add it later. Its error text doesn't hold the body, so call `error_code()` on the API error instead.